The draft-response skill in Anthropic's customer-support plugin names five occasions for its use. These are answering a product question, responding to an escalation or outage, delivering bad news such as a delay or a won't-fix, declining a feature request, and replying to a billing issue. In each case the skill has Claude draft a professional, customer-facing response tailored to the situation and the relationship.